**Briefing: Accounts, Rules and Tags in tres-erp-rule-suggestions**

*Purpose.* The tres-erp-rule-suggestions skill helps users create ERP accounting rules for crypto organizations on the Tres Finance platform. Using a layered rule engine, it maps each transaction type to the correct chart of accounts entries. It ships in the TRES Finance plugin for Claude Code, in the anthropics/claude-plugins-community repository. Three of the inputs that it collects in Step 1 are described here.

*Accounts.* The chart of accounts is the list of ledger accounts that rules assign transactions to. The skill fetches it with `integrationAccount(isDeleted: false, limit: 500)`, asking for `name value type`. The result is saved as `chart_of_accounts.txt`, headed `CHART OF ACCOUNTS (N accounts):`, with accounts grouped by type and each written as `"<name>" (<value>)`.

*Rules already in place.* A single `erp` query supplies these:

```graphql
query {
  erp(limit: 1) {
    results { id customRules defaultRule }
  }
}
```

Full structured rule objects come back in `customRules`. In `existing_rules.txt`, every rule is given three things: a name, a conditions summary, and its account assignments.

*Tags.* Tres Finance labels transactions with system-assigned classification activities and with user-assigned custom activity labels. The skill's instruction to Claude is to show both together in one merged "TAGS" section. It states the prohibition directly: "Never present classification activities separately — they ARE tags."